Anthropic's automated code review process raised the share of pull requests (PRs) that receive substantive review comments from 16% to 54%, according to Deputy CISO Jason Clinton's July 21, 2026 article on securing Anthropic's AI-native software development lifecycle. The increase came as the team gained confidence in the findings by requiring review agents to write a proof that each finding is valid. Anthropic also determined that approximately a third of the bugs behind past claude.ai incidents would have been caught by the automated processes it has now implemented.